The tunnel stack for MCP tunnels in Claude Enterprise is the software that you run on your own pods or hosts. It includes a tunnel client, a proxy and a setup component. Its configuration covers two kinds of options: proxy settings and chart values. The proxy is the component that connects to your MCP servers. The stack deploys with Helm on Kubernetes, where a chart is used, or with Docker Compose on a Linux host.